**The Internal user type on the OAuth consent screen**

**Internal** is the OAuth consent screen user type to select for in-app Google sign-in in Claude Desktop on 3P when the Google Cloud project belongs to a Google Workspace organization. The administrator sets it under **APIs & Services → OAuth consent screen**, in the same project where Claude models are enabled for Google Cloud's Agent Platform (formerly Vertex AI). An Internal app is limited to users in that Workspace and needs no Google verification, regardless of the scopes it requests. It is strongly recommended for enterprise deployments.